When a vending-machine operator discontinues remote price changes mid-shift, the developer strips the `set_price` tool from the running agent and wonders what happens to a call that was still pending.

In a Claude Managed Agents session with async tools, which let the agent work on while calls are open, removing a tool from the primary thread's agent makes the server close a waiting call to it. The server writes an error result (for a custom tool, a `user.custom_tool_result` that your client didn't send) and ignores any answer that arrives later. The script that made the call isn't ended; it continues.

Closing the call is not the same as blocking the action. A self-hosted worker can still run a closed call, so an operator whose tool calls run there can't count on the removal to stop the price change. Block the change in the code that performs it.